An accounts payable supervisor forwards hundreds of supplier PDFs each month and has seen odd ones, including a statement with instructions typed into its footer. Before letting an automated close process open them, he wants to know exactly what the part that reads these files is able to do.

In the Month-End Closer managed-agent template, part of the GitHub repository anthropics/financial-services, that part is a worker named `ledger-reader`. The template classes supporting invoices and vendor statements as untrusted, and `ledger-reader` is the tier that touches them.

Its abilities are short to list. It has the `Read` and `Grep` tools only, and it has no connectors. It therefore lacks `Write` and `Edit`, which belong to the `poster` tier, and it lacks the read-only internal-gl connector, which belongs to the `rollforward` / Orchestrator tier. Neither of those two tiers touches the untrusted documents.